# On-call briefing: the week Claude Fable 5.2 takes production traffic

This briefing is for engineers whose service assembles the Messages API `messages` array in its own code. Where Claude Code, claude.ai, Claude Managed Agents or the Claude Agent SDK manages the history, the prefix check changes nothing.

**The term to know.** Each Claude Fable 5.2 request gets a prefix check. It fails if `system`, `tools` or earlier messages were changed mid-conversation and thinking blocks are then sent back.

**What should be done already.** Someone ran a session with the `thinking-binding-controls-2026-08-01` beta header and `prefix_mismatch_behavior: "drop_block"`, logged `input_transformations`, and fixed every `prefix_binding_mismatch` entry. Someone also checked rate limits before traffic moved from `claude-fable-5-1` to `claude-fable-5-2`. The limit that Claude Fable 5.1 shares with Claude Fable 5 does not cover Claude Fable 5.2, which has a separate one.

**What to watch.** That depends on the production setting:

| `prefix_mismatch_behavior` | Result of a failed check | Monitor |
|---|---|---|
| `"error"` (default) | 400 error | 400 errors |
| `"drop_block"` | Affected blocks dropped, request continues without that reasoning | `input_transformations` entries |

**If the 400s appear.** Resending the same body won't clear the error. You may set `"drop_block"`, which needs the beta header, while the edit is being fixed. Open a ticket to undo it, because it is a stopgap and dropped blocks can raise output tokens.

**If you also run Claude Mythos 5.2.** A failed prefix check returns a 400 error there too, and on Amazon Bedrock that is a breaking change from Claude Mythos 5.1. Code that alters `system`, `tools` or earlier messages between requests should be tested against `claude-mythos-5-2`.